A developer at a fleet-maintenance company built a server that lets Claude read repair logs. Mechanics like it, but they complain that they keep getting logged out and must sign in again.

The server is a remote MCP (Model Context Protocol) server added to Claude as a custom connector, and the place to look is its authorization server. To keep people signed in, the authorization server needs to issue refresh tokens. Claude requests the `offline_access` scope when the authorization server's metadata lists it in `scopes_supported`. The developer therefore checks two things: that `offline_access` appears in `scopes_supported` in the metadata, so that Claude asks for it, and that the authorization server issues refresh tokens.